`skills-2025-10-02` once served as the beta header for Claude's Skills API, and `files-api-2025-04-14` did the same for the Files API. Both APIs are now out of beta, so neither value is required. Sending one is not an error: the request keeps working. It does affect the reply, though, because a request carrying the old header receives the old beta response shape.